**Is Priority Tier capacity counted in requests per minute? I'm guessing it's a quota on calls.**

It's counted in tokens. On the Claude API, Priority Tier capacity has two measures: input tokens per minute and output tokens per minute.

When handling a request, Anthropic assigns it to Priority Tier if your organization has sufficient capacity in those measures. Otherwise the request proceeds at standard tier, the default tier with best-effort availability. Token types are also weighted, so some count for more or less than 1. A token read from the prompt cache, for instance, counts as 0.1 tokens of input capacity.

Priority Tier is limited to organizations with an existing capacity commitment. Service tiers are legacy, and commitments are no longer sold.